**Changing region, credentials or pinned models for Claude Code on Amazon Bedrock**

A user who set up Claude Code on Amazon Bedrock may later want a different region, new credentials, or other pinned models. The wizard that handled the first setup, where it requested a region, checked which Claude models the account is able to invoke, and offered to pin them, can be opened again whenever needed. Existing pins serve as the starting point of its model pin step. The command that brings the wizard back is `/setup-bedrock`.